You never sent `"disabled"`, only `"between_tools"` to Claude Sonnet 5.5, so why does the error say that thinking is disabled? The Claude API uses that wording for both types. Failures related to turning off thinking arrive with status 400 and the type `invalid_request_error`. Where the message suggests enabling thinking, there are two ways to comply: omit `thinking` from the request, or send the value below. Either one gives you adaptive thinking.

```json
"thinking": {"type": "adaptive"}
```